**Choosing among the skills in the Metricool Social Media Management plugin**

The Metricool Social Media Management plugin for Claude includes three skills: metricool-get-started, metricool-insights and metricool-best-time. The right one depends on what the user wants to find out or get done.

*If Metricool still needs setting up, or a network needs connecting,* the match is metricool-get-started. This skill checks the connection, shows which brands and networks are connected, and connects or reconnects a network. It also resolves which brand a request means, and it takes the user to a first result by scheduling a first post.

*If the question is how the accounts are doing,* metricool-insights answers it. The skill reads the last 30 days of every connected network. It opens with the whole brand at a glance, then names the best post and the one thing to fix first.

*If the question is when to publish,* metricool-best-time fits. It draws on Metricool for the best days and hours to post on each of the user's networks, and it shows the top three slots per network in the brand's time zone. It then offers to schedule a post in the top slot.

Two of the three skills involve scheduling. With metricool-get-started the scheduled item is a first post, while metricool-best-time offers to place a post in the highest-ranked slot.